**Q: There seem to be two back-end routes for unlinking a Linked billing customer. Are they interchangeable, or should I care which I use?**

They differ in four ways in the Claude Platform OAuth beta.

A revocation request is sent to `auth.claude.com`, uses your app's client authentication, and takes no beta header. It can end a single connection or all of your app's connections on a user profile.

The unlink endpoint lives on `api.anthropic.com` and authenticates as your operator service account. It requires the beta header `user-profiles-search-2026-08-30`, and it ends all of your app's connections on the profile.

If you need to end just one connection, identified by its `connection_id`, use the revocation request.